**Export options in integration-management**

The `integration-management` skill of the corporate-legal plugin, in Anthropic's claude-for-legal repository, lets its `--export` mode be adjusted with two options. `--format` takes `csv` or `table`. `--section` takes `all`, `consents`, `contracts` or `workplan`. Separately, the skill accepts `--deal [code]` to specify which deal it is working on. The full argument hint reads:

```
[--init | --contracts | --report | --update | --export [--format csv|table] [--section all|consents|contracts|workplan]] [--deal [code]]
```